A CBC, BMP or CMP panel goes on the claim under its panel code rather than broken into component tests, and a lab or pathology test counts when it was ordered and its result is in the note. Each imaging study is recorded with its modality, body part and the view/contrast detail the documentation gives. Vaccinations administered, infusions, therapeutic injections, ECGs, pulmonary function and physical therapy fall under medicine services. Claude follows these rules when using `procedure-coding`, a skill in Anthropic's anthropics/healthcare GitHub repository.